A Mac administrator has saved a client certificate and key as PEM files for her company's proxy and needs to tell the desktop Claude app's sessions where they are.

For a gateway that requires mutual TLS (mTLS), sessions in Claude Desktop on third-party (3P) run on Claude Code, so the absolute paths go in `env` of Claude Code managed settings. They apply to every user of the device. On macOS the file is `/Library/Application Support/ClaudeCode/managed-settings.json`:

```json
{
  "env": {
    "CLAUDE_CODE_CLIENT_CERT": "/path/to/client-cert.pem",
    "CLAUDE_CODE_CLIENT_KEY": "/path/to/client-key.pem"
  },
  "parentSettingsBehavior": "merge"
}
```

If these are the device's first managed settings, she must include `parentSettingsBehavior`; without it, they can replace Claude Desktop's policy, including the sandbox. If the device already has managed settings, she leaves that key as it is.